A platform engineer for an internal IT helpdesk bot prefers scripts to clicking through dashboards. He needs to hook the company's bucket up to a Claude Platform workspace and asks whether the whole job can be done in code.

Part of it can. Customer-owned storage in Enterprise Frontier Safeguards (EFS), which is in beta, keeps workspace data in a bucket in the customer's own cloud account. On Claude Platform, the setup is to create the bucket, its key, and its roles, then connect them in the Claude Console. The Admin API offers another route: it can register, activate, and attach the bucket.

One step stays in the Console. Even with the Admin API, the setup file comes from the Claude Console, so his plan needs a visit there alongside the scripted register, activate, and attach steps.